Choosing a `self_hosted` environment for a Claude Managed Agents (beta) session puts a duty on your integration: it must provide `agent_toolset` results. Developers who rely on the CLI or the SDK helpers get this done for them. The event type that carries those results is `user.tool_result`, and sessions with any other kind of environment do not use it.